Last month, the builder of a language-tutoring app added her own encryption key to a Claude Platform workspace as an experiment. She has decided that she preferred the earlier arrangement, in which the workspace kept no data, and she is looking for a way to switch retention back off.

She can't do that in this workspace. Once a customer-managed encryption key (CMEK) is attached to a Claude Platform workspace, data retention can't be turned off for that workspace.

The way back takes two steps. She creates a new workspace that doesn't retain data, then moves the tutoring app's traffic to it. For later experiments with CMEK, she can attach the key to a workspace where she is content for retention to stay on, since attaching it removes the option to turn retention off.